**My `respx` mocks stopped matching after the `anthropic` 1.x upgrade**

*I moved the `anthropic` Python SDK from 0.x to 1.x, and my `respx` routes for Claude API calls no longer see any requests. I didn't edit the tests. What happened?*

The SDK's traffic moved away from the library your mocks patch. In 1.x the HTTP layer is `httpx2`, a maintained fork of `httpx`, so mocking that patches `httpx` no longer observes SDK requests. The loss of visibility is silent.

`respx` isn't the only tool to check. Search your tests for `pytest_httpx` (and `httpx_mock`), `vcr` and `MockTransport` as well. Tests that mock SDK traffic through `httpx` need editing, and they should still verify something meaningful afterwards. Mocks covering your `httpx` calls to other services are an unrelated use and can stay.